"SOC 2 compliant and built for production scale" is how one listing in the Claude marketplace on claude.com ends its product description. The phrase makes a compliance claim and a scale claim. The product it refers to is Nimble, the connector that, by the listing's account, connects AI agents to the live web.